A director of engineering is invited to an agent-building session and hesitates. He uses LLMs and is at ease in a terminal, but he last shipped production code years ago and dreads debugging in front of peers.

He is the intended attendee of the Claude Agent SDK workshop (anthropics/agent-sdk-workshop, for the Python SDK). It targets technical leaders at VP or Director level who are familiar with LLMs and comfortable in a terminal but may not have written production code recently.

Attendees never write code during the session. Every capability is pre-built, so he will not author `@tool` decorators or `AgentDefinition` objects, although he will read them in the repository's code. His decisions are which toggle to flip, which tool category to pick and what prompt to write. The working loop is flip, run, observe, in place of write and debug.